**Current warnings for one state, on request**

A school district's transportation coordinator checks weather websites by hand before sending buses out. The district's developer, Samir, wants her to ask Claude for Desktop for the active warnings in their state.

The `get_alerts` tool from the Model Context Protocol (MCP) weather server tutorial does this job. It is written with the Python MCP SDK (2.4.0 or higher, Python 3.11 or higher). The tool takes a two-letter US state code and uppercases it, so `ny` becomes `NY`. It then requests `{NWS_API_BASE}/alerts/active/area/{state_code}` from the National Weather Service API. When alerts exist, each is formatted as text, and the blocks are joined with `\n---\n` to form the tool's text content. In this excerpt, `make_nws_request` fetches the JSON, `alerts` is the parsed result, and `format_alert` renders one alert.

```python
NWS_API_BASE = "https://api.weather.gov"

state_code = state.upper()
url = f"{NWS_API_BASE}/alerts/active/area/{state_code}"
data = await make_nws_request(url)
...
text = "\n---\n".join(format_alert(alert) for alert in alerts.alerts)
```